If `/memories/projects` is a folder, an attempt to edit text at that path gets the answer a missing file would get. In the Claude API memory tool, where your application runs the file operations, a request to add lines there is met with the recommended `Error: The path /memories/projects does not exist`. A request to swap text there is met with the longer `Error: The path /memories/projects does not exist. Please provide a valid path.` The shorter string belongs to the `insert` command and the longer one to `str_replace`.